**I put an important rule halfway down my `SKILL.md`. Can Claude see it before the Agent Skill kicks in?**

No. The body of `SKILL.md` stays on the filesystem, outside the context window, until a user's request matches the Skill's `description`. At that point Claude reads the file using bash, with a command such as:

```bash
cat pdf-processing/SKILL.md
```

Your rule becomes visible to Claude only after that read. Beforehand, the Skill is represented by just its `name` and `description`, the YAML frontmatter fields that load at startup. Anything that should influence whether Claude picks the Skill therefore belongs in the description, which must say both what the Skill does and when to use it.